The `providers/` folder of the Claude for Financial Advisors plugin is where descriptions of a single provider's behaviour are kept. The plugin's skills and agents state connector behaviour generically and never describe how one provider behaves. Since they leave that description out, CONTRIBUTING.md directs it to provider files, stored as `providers/<provider>/<job>.md`.